The default permission policy, meaning the rule for tool calls that applies when you set none, is not uniform in the Claude Managed Agents API (beta). The agent toolset and custom tools receive `always_allow`, so their calls run without a check. MCP toolsets receive `always_ask`, so each call waits for your approval. Amazon Bedrock is the exception: there, an agent toolset or MCP toolset that a request sends with no permission policy gets `auto`, under which the server decides to allow, deny, or ask, or it gets `always_ask` where `auto` isn't available.